Take the 13 models that Amazon Bedrock (bedrock-runtime) supports for the browser use tool, the Messages API toolset for acting on webpages in an application-run browser, and remove Claude Mythos 5.1 and Claude Mythos 5.2. What remains is Claude Haiku 5.5; Claude Sonnet 5, 5.5, and 5.6; Claude Opus 4.8, 5, 5.5, and 5.6; and Claude Fable 5, 5.1, and 5.2. Those 11 models are exactly the ones supported for the tool on Claude Platform on AWS.